**Hi! First week with Claude Managed Agents. What's inside the `error` field when a workflow run reports a problem?**

It holds two fields, `type` and `message`. In Claude Managed Agents (beta), a dynamic workflow run (a job the session's agent starts and spreads over threads) reports trouble with the `workflow_run.error` event, and its `error` object has exactly the fields you also find in `result.error` on `workflow_run.status_ended` when the run ends in failure. That `result` has this form:

```
{"type": "error", "error": {"type": ..., "message": ...}}
```

The location differs: `error` sits at the top level of `workflow_run.error`, while `workflow_run.status_ended` has no top-level `error` and nests it under `result`. One helper function can format both. New error types can be added, so treat an unrecognized one as a generic failure.